When a number on a Claude-built dashboard looks wrong, the way to investigate is to open that chart's query and see how Claude arrived at it. The chart also shows the time its data was last refreshed. A user who finds the query counting something other than what they intended tells Claude what to fix. This works because Claude Data has Claude write one query for each chart's data and run it on the user's connected source.